The organization admin for a sports analytics company wants Claude API traces from every workspace except a noisy sandbox. His observability backend also has small limits on field size.

The telemetry destination form in the Claude Console (Settings > Telemetry destinations, admins only) handles both. A destination is the OTLP endpoint where the Claude API delivers its own spans, which are in beta. Besides the endpoint URL, he fills in four fields:

- **Request headers:** his backend's auth header. Values are write-only after save.
- **Workspaces:** All, selected, or all except. He picks all except and excludes the sandbox.
- **Maximum content size:** optional. Empty means up to 8 MiB per span, so he lowers it to suit his backend.
- **Content mode:** Metadata only or Full content. It is independent of the SDK's `traces.content_mode`, so each needs a deliberate choice.